**Q: As an engineer on an AWS-heavy team, I'm curious: what did Thomson Reuters gain day to day by running Claude in Amazon Bedrock?**

CTO Joel Hron pointed to continuity of services. In Anthropic's case study he said that Thomson Reuters' engineering teams "can leverage data easily and use existing AWS playbooks." He also named a benefit for security and governance: running Claude in Amazon Bedrock allows Thomson Reuters to be more transparent with customers about how it is controlling AI. Hron described the company as "a very close partner of AWS" and said that leveraging this partnership has been a helpful synergy.